**Airbnb Search & Listings: An Overview**

Airbnb Search & Listings is a plugin in the Claude plugin marketplace on claude.com. Its listing classes it as a Desktop Extension and sums up its purpose in one line: "Search Airbnb listings with advanced filtering and get detailed property information." That line names two jobs, finding listings and examining a particular one.

The first job is search. According to the marketplace listing, which calls the extension "comprehensive," a search of Airbnb can be narrowed with various filters. Four are named outright: location, dates, guest count and price range. The description follows these with "and more," so the four named filters are examples and not the complete set.

The second job is retrieval of detail. For a specific property, the extension can get information that includes the amenities, the policies, details about the location and the property's highlights. Where the filters act on many listings at once, this information concerns one property that a person wants to know more about.

One default setting governs how the extension behaves toward the website. A robots.txt file is the file in which a site states rules for automated programs that visit it, and Airbnb Search & Listings respects robots.txt by default. An option exists to override that behavior, and the listing gives the purpose of the override as testing.